**I assumed server-side cleanup of tool output was free since it only removes tokens. Is there a hidden cost?**

There is one if you use prompt caching. Whenever `clear_tool_uses_20250919`, the tool result clearing strategy in Claude API context editing (beta, header `context-management-2025-06-27`), removes content, cached prompt prefixes are invalidated and you incur cache write costs. Requests that follow can reuse the newly cached prefix, so the cost is tied to each clearing event.

The way to manage it is to clear enough tokens that the invalidation pays off. The `clear_at_least` parameter ensures a minimum number of tokens is removed each time:

```python
{
    "type": "clear_tool_uses_20250919",
    "clear_at_least": {"type": "input_tokens", "value": 5000},
}
```

By default `clear_at_least` is not set.